Two model names, not one, may need to change when an agent in Claude Managed Agents is moved to Claude Fable 5.2 or Claude Mythos 5.2. That move uses the dedicated Managed Agents steps rather than the Messages API migration path. The first name is the agent's own. The second exists only on agents with an advisor, and because a Claude Fable 5.2 executor (the advised model) requires `claude-fable-5-2` or `claude-mythos-5-2` in that role, one of those IDs goes in the advisor's `model`.